`sensitivity_labels.type` doesn't work as an encryption detector. This file frame field, sent to an AI security server by the beta file checks of Claude Enterprise Inference hooks, reports the outcome of a Microsoft Purview label read, and encrypted uploads are spread across its answers. A PDF file that opens with no password normally gives `found`. An encrypted ZIP file normally gives `not_applicable`. Denying `unreadable` touches neither of them, so that rule doesn't block every encrypted file.